Three end customers using EFS means three projects and three user profiles. When a company serves Claude to its own customers through Amazon Bedrock and offers them customer-controlled storage for retained prompts and responses, no two of those customers share a Bedrock project. The projects sit in the company's AWS account, the user profiles sit in its Anthropic organization, and each project is linked to the user profile of the same customer. The safeguard is on inside each of those projects and off for the account as a whole. This is how a platform arranges Enterprise Frontier Safeguards (EFS) on Bedrock.